"What was verified" is the closing paragraph of the Claude Security plugin's `CLAUDE-SECURITY-RESULTS.md`. It describes the pipeline that produced the findings, the votes each finding survived, and the stamp's `verification.status`. Under the plugin's report spec, any status other than `"verified"` must be explained in plain language, with what to do about it, and not buried. When the status is `"verified"` but a researcher did not return, the paragraph says that `"verified"` does not cover the missing readings.